`CLAUDE_CODE_DISABLE_CFC_PROMPT` gained a wider effect in the Claude Code VS Code extension with version 2.1.314 on October 30, 2026. It began to also stop the extension from adding the Claude in Chrome instructions to a session's messages. The variable did not remove the browser tools, which stayed available in the session.

```
CLAUDE_CODE_DISABLE_CFC_PROMPT
```